**The `verify` skill and commits in Claude Code**

A skill named `verify` gained a special role in Claude Code 2.1.286, released September 30, 2026. If the project skills or the user skills included one with that name, the commit guidance told Claude to run it right before committing. Two kinds of commit were exempt: those that change only docs and those that change only tests.